Last year an intern wrote a scoring script for a real-estate listing writer that runs on Claude. It still executes and prints a number, and the team plans to use it as the yardstick for a round of prompt improvements. Nobody has reviewed its test listings or its grading logic since.

Before `/claude-api hillclimb` iterates against an eval, the eval is audited in three parts: the cases (the fixed prompts), the runner (the code that executes them) and the grader (whatever assigns the grades). The intern's script needs this because an eval that was not built through the `/claude-api build-eval` flow has not had those checks.

The hill-climbing flow also has a short list of checks that must pass before round 1, such as recomputing the headline number from per-case results. That list is only a subset of the full audit checklist and does not replace it.